**Reading the state of a registered bucket**

Verification and Workspace attachment determine the status that a bucket shows in the Claude API's beta External Storage feature. An unverified bucket is `pending_configuration`. One that is verified, attached to no Workspace and unused by Anthropic is `available`. Attachment to one or more Workspaces makes it `active`. A bucket with no attached Workspace can also be `draining`, a state in which reattachment remains possible unless `removal_started` is true. These four values are the possible contents of `status.type` on the `BetaExternalStorage` object.